A `fallbacks` entry, part of server-side fallback in the Claude API, is one of two ways to send a request that carries a structured outputs schema from an earlier model to a later one. The entry has to name the later model itself. The other way is to put the later model's name in `model`. "Earlier" here means Claude Mythos Preview or any model with a version number of 5.5 or lower, such as Claude Opus 5.5. Without one of these explicit names, the request doesn't move to a later model.